**How is the output of Millennium's digital risk analyst kept auditable?**

Anthropic's article on its partnership with Millennium, dated August 6, 2026, names three measures by which the Claude-based digital risk analyst provides secure, auditable analysis:

1. It logs its reasoning.
2. It tests its actions in sandboxed environments.
3. It requires human experts to evaluate and approve its decisions.

The third measure means the analyst's decisions are subject to approval by people. These three safeguards are Anthropic's description of how the tool, co-developed with the investment firm, works.